A teacher educator is studying why some generated lesson plans spill past their page limit. In one draft, she finds whole worksheet questions copied into the plan's summary of what students will do.

That pattern is the one Anthropic's `k12-lesson-differentiation` skill warns about. Its social studies reference limits the teacher plan to 3 pages, about 1,200 rendered words, and says "the most common overrun is a Worksheet tasks line that restates worksheet content instead of naming it."

The Worksheet tasks line is the row of the plan's Tier Design table that lists what is printed on each tier's worksheet. Claude is told to keep each cell to 40 words or fewer and to name every printed task in order, as in the reference's example: "Source A read (annotation guide), Sourcing organizer, Claim paragraph". The fix for her draft is to replace the copied questions with task names.